Two checks stood between a Claude Managed Agents agent and any URL it tried to fetch from October 20, 2026, redirect targets included. One was the `allowed_domains` or `blocked_domains` list configured on the agent's `web_fetch` tool. The other was set by an organization admin: with web fetch left on, the admin could list allowed or blocked web fetch domains for the entire organization on the Claude Console's **Capabilities** page. Clearing only one check was not enough.